A recruiting platform's hiring panels talk in small multi-person Slack chats. A developer wants to manage Claude in those chats with the same script that configures ordinary channels, and most calls are rejected.

Those chats are group direct messages, and the Claude Tag API (beta, Claude Enterprise organizations only) accepts few requests for them:

| Request | Result |
| --- | --- |
| Setup request for one that isn't set up | `400` |
| Setup request with no settings object for one that's already set up | `200`, as for a read |
| Settings sent in a setup request or an update | `400` |
| Attaching a Claude Tag Bundle | `400` |
| Detaching a Bundle that a person attached | Allowed |
| Removal | `400` |

Claude's use in a group direct message sets it up, after which it is listed and readable. The script can read these chats and detach Bundles that people attached, and it should skip configuration, attachment, and removal.